**I like tidy files, so I renamed my claude.ai export, re-zipped it, and filed it deep in a folder tree on my Windows PC. Is that okay for importing with Choose file…?**

Go back to the original download. When you import a claude.ai export into Claude Desktop on third-party (3P) through **Choose file…**, every `.zip` file should be just as you downloaded it: keep the name it came with, and don't compress it again. Location also matters on Windows, where the full path of each file needs to stay under 260 characters. Moving the files into your Downloads folder is one way to shorten the path. These are the first things to check when a file import fails with a code such as `IMPORTER_EXIT`.